# Design note: visibility into a service built on the Anthropic Python SDK

**Goal.** The service sends Messages requests and runs Managed Agents sessions. The team wants traces, cache information, session outcomes and usage figures.

**Decision.** Require version 1.14.0 or later of the Anthropic Python SDK, the latest of the releases named below.

**Traces.** Native OpenTelemetry tracing arrived in 1.14.0 (2026-10-14). The service already registers a global tracer provider, which is the condition for the SDK to create spans. Those spans are exported together with the service's existing traces, and requests carry trace context headers from the global propagator. A batch job that should stay untraced can pass `open_telemetry=False` to its client or run with `ANTHROPIC_OPEN_TELEMETRY=false`.

**Cache information.** Version 1.9.0 (2026-09-28) made cache diagnostics generally available (GA), exposed as `diagnostics` on both `Message` and `MessageCreateParams`. That release also introduced the `between_tools` thinking type and an option to run tool calls while the reply streams.

**Session outcomes.** From 1.10.0 (2026-09-30), Managed Agents session idle events had a refusal stop reason and `stop_details`, and session errors had repository error types. The service will log both. If it adopts the MCP tunnels beta, the same release matters: the create response began returning the one-time relay `token`, and Tunnel gained a `transport` object that is read-only.

**Usage and spend.** Version 1.10.0 made the Organization API endpoints GA and added per-user usage and cost reports, Claude Enterprise analytics and spend limits to the Admin API. Listing spend limits required one more release, 1.11.0, also dated 2026-09-30. The role-based access control (RBAC) groups and roles, Plugins, Plugin Marketplaces and removal of a plugin's org-wide installation setting that came with 1.10.0 are out of scope here.